`https://{resource}.services.ai.azure.com/anthropic/v1/*` is the endpoint pattern for Claude in Microsoft Foundry. The `{resource}` placeholder stands for the name of your Foundry resource, so it is worth noting that name when you provision the resource. A resource named `example-resource` therefore gets endpoints under `https://example-resource.services.ai.azure.com/anthropic/v1/`. The pattern applies whether you authenticate with an API key or with a Microsoft Entra ID token.